Accuracy close to that of Claude 3.5 Sonnet, at the price and speed of Claude 3 Haiku, was what Anthropic said customers could obtain from December 3, 2024. The claim was limited to specific tasks. Claude 3 Haiku was, in Anthropic's description, the most cost-effective model of its last generation, and the gains came from transferring the knowledge of Claude 3.5 Sonnet into it. The service doing this, available that day in preview, was Amazon Bedrock Model Distillation.